**Q: We approved a Claude Desktop extension by mistake, and now I'm wondering whether we want the approved list at all. How do I reverse either decision?**

Both changes to the desktop extension allowlist (Team and Enterprise plans) are made in **Organization settings > Connectors**.

To take one extension off the list, open the three-dot menu on its row and select **Remove from allowlist**. For an extension your organization uploaded, select **See details** first.

To let members install any extension again, turn off the **Limit the desktop extensions that your team can install on their desktop.** toggle. On Enterprise plans, a member whose custom role sets **Libraries** to **Can manage** can change the list but can't change that toggle.